Custom tools in Claude Managed Agents (beta) are run by your application itself. Permission policies, the settings that control which tool calls can run, cover custom tools along with the agent toolset and MCP toolsets. Since execution happens in your code, the application has to check the permission outcome of each custom tool call before it runs that call.